`cookieJar` is an MCP Inspector catalog field for Streamable HTTP and SSE servers, defaulting to `false`. Turned on, it keeps an in-memory cookie jar for the connection, which suits a server behind a load balancer that routes by cookie affinity. The cookies last for one connection, are never written to disk, and are never sent to another origin.

```json
{
  "type": "http",
  "url": "https://api.example.com/mcp",
  "cookieJar": true
}
```